**We added `private_key_jwt` to our metadata and now Claude shows up with a client ID ending in `confidential_client`. Is that legitimate?**

Yes. If your authorization server uses Claude's Client ID Metadata Document and lists `private_key_jwt` in `token_endpoint_auth_methods_supported`, Claude uses this client ID for Enterprise Managed Auth, the auto-connect feature on Team and Enterprise plans:

```
https://claude.ai/oauth/mcp-oauth-client-metadata/confidential_client
```

Accept it as well as the public document's URL. Claude authenticates with a signed client assertion, which you verify with the keys at the `jwks_uri` in the `confidential_client` document.

Adding or removing `private_key_jwt` can change the client ID that Claude presents. That can stop sign-ins with identity provider-issued assertions until administrators update the ID, so tell them before you make the change.